A new hire at a retail company cannot get Claude's Chrome integration working on his Mac, and he suspects that his sandbox setting is being ignored too. He wants to know whether the fault is his or the IT department's.

Running `claude doctor` can tell him. Claude Code 2.1.353 added a Claude in Chrome section to that command, which shows when an organization's policy disables Claude in Chrome and names the policy key responsible.

The same release added two `claude doctor` warnings on macOS and Linux. One flags Windows-style sandbox paths in the user's own settings. The other flags a managed `sandbox.enabled: false` that turns off the user's own sandbox setting. With the policy key and any warning in hand, he can take a precise question to his administrators.